**When renaming a federation rule also requires a new `match`**

A request that only changes a federation rule's name or description is not always enough in the Claude API. Suppose the rule uses GitHub Actions, GitLab, Buildkite, Terraform Cloud or Google as its issuer, and its stored match conditions don't constrain tenant identity. Then the same request has to carry a `match` that does, for instance through a CEL condition on `claims.repository_owner`. The reason is that Update Federation Rule verifies the tenant-identity requirement each time a rule on these shared issuers is updated.